Dynamic workflows in Claude Code have three parts, as Anthropic describes them. Claude first writes its own orchestration script, meaning a script that coordinates the work. It then fans the job out to subagents, tens to hundreds of them, which run in parallel within a single session. Last, Claude checks the results before anything reaches the user. The feature was announced on May 28, 2026, as a research preview on Max, Team, and Enterprise plans.